The same disk warning keeps turning out to have the same cause, and Noor, who maintains her hosting team's operating docs, wants that knowledge written where engineers actually look. She has no time to comb through old notes for it.

The claude-tag-oncall plugin for @Claude Tag in Slack has a path for this, starting from its oncall memory, the shared notes that hold one section per team. A fact recorded there gets proposed for promotion into the team's own runbook or policy doc in either of two cases: it has been confirmed three times, or it has grown into a procedure. Promotion is a proposal, and a person such as Noor accepts it. Afterwards the memory keeps a dated pointer.